**I only use Claude Code through the VS Code extension. How do I get to my plugins without opening a terminal?**

Type `/plugins` in the extension's prompt box, and the plugins dialog opens. Notice the plural: the VS Code extension uses `/plugins`, while the panel in a terminal session is opened with `/plugin`. From the dialog you can manage plugins on the **Plugins** tab and marketplaces, the catalogs plugins are installed from, on the **Marketplaces** tab. Changes you make in the dialog apply to the Claude Code sessions that are open in that VS Code window.